A Compliance Access Key with the `read:compliance_user_data` scope can turn an ID from the Claude Compliance API Activity Feed into a name or title. Take the activity's `claude_file_*`, `claude_proj_doc_*` or `claude_artifact_version_*` ID and pass it to the matching metadata endpoint for files and artifacts. The lookup has two limits: it does not work once the file, document or artifact has been deleted, and it does not work when the activity carries no such ID.